# How to check a Xero ledger for duplicates with month-end-prep

The month-end-prep skill in Anthropic's small-business plugin gives Claude specific instructions for finding duplicates in a Xero ledger during month-end close.

**1. Choose the right records.** Scan bills and invoices, not bank lines. The skill's gotchas reference explains why: a bill entered twice in Xero sits as two unpaid documents and produces no bank line until one of them is paid. A bank-side scan therefore reports the ledger clean while the duplicate waits to be paid twice. The reference's example of this mistake is "Scanned 212 bank transactions for the month. No duplicate pairs found." In that case the duplicate is in the bills list, not the bank feed.

**2. Compare whole documents.** A purchase split across categories is, in Xero, one document whose `line_item_cardinality` is above 1. Comparison happens between documents and never between lines.

**3. Apply the matching test.** Look for pairs of documents with:

- the same contact
- the same total
- dates within 5 days
- both unpaid, or one already paid inside the window

The skill singles out the paid-once-about-to-be-paid-twice case as the costly one.

**4. Report the scope of the scan.** Claude is told to say what was scanned, in words such as "bills and invoices, not bank lines", so that the business owner knows what a clean result covers.

The mapping for this Xero work is kept in the skill's xero-reconcile.md file.